**An annotated limit request, field by field**

A support-automation team on Claude Models on Google Cloud (Anthropic managed), the Anthropic-run Claude API reached through a Google Cloud project, has outgrown its limits. In the Claude Console it opens the Rate limits page and clicks **Request higher limits**. Its measurements for the busiest minute show 900,000 input tokens, of which 600,000 were read from the cache, and 80,000 output tokens. Every field must be filled in, and rough estimates are acceptable for the numbers.

| Field | Entry | Note |
|---|---|---|
| **Which models?** | Two models | The token numbers apply to each one chosen. |
| **Peak tokens per minute**, **Input** | 300,000 | Cache reads are excluded because, for most models, they don't count toward input-token limits. |
| **Peak tokens per minute**, **Output** | 80,000 | This is a per-minute peak, never a daily total. |
| **What are you building, and why do you need higher limits?** | Use case and reason | The second model needs smaller numbers, so they go here. |
| **Expected monthly spend** | 12000 | The value is a whole number of US dollars. |
| **Contact email** | One address | Anthropic Support replies here. |

The team adds one more sentence to the description, asking for a higher monthly spend cap. The Start, Build, and Scale usage tiers each have such a cap, and reaching it pauses API usage until the next month. This request is how the cap gets raised or access gets restored sooner.

After **Send request**, the organization must wait 24 hours before sending another. The form is unavailable to organizations with HIPAA readiness enabled, a zero data retention (ZDR) arrangement, or customer-managed encryption keys (CMEK) turned on.